# The `worktree` setting in Claude Code

A git worktree is an additional working directory attached to the same repository. Claude Code creates worktrees for the `--worktree` flag, the `EnterWorktree` tool, isolated subagents, and background sessions. One key in `settings.json`, named `worktree`, governs how those worktrees are created and managed.

The value is an object, and it is unset by default. It accepts five sub-keys: `baseRef`, `symlinkDirectories`, `sparsePaths`, `bgIsolation`, and `location`.

## Where the key can go

Four of the five sub-keys work in any settings file:

- user settings, `~/.claude/settings.json`
- project settings, `.claude/settings.json`
- local settings, `.claude/settings.local.json`
- managed settings, which an organization deploys

The exception is `worktree.location`, whose scope is user settings only.

## The starting point of a new worktree

Every new worktree branches from some git ref, and `worktree.baseRef` picks it. The default, `"fresh"`, uses `origin/<default-branch>`, which gives a clean tree that matches the remote. The alternative, `"head"`, uses the current local `HEAD`, so commits that haven't been pushed and the state of a feature branch are present in the new worktree.

## Combining sub-keys

Sub-keys sit side by side in the same object. The following configuration makes two choices at once:

```json
{
  "worktree": {
    "baseRef": "head",
    "symlinkDirectories": ["node_modules"]
  }
}
```

With it, Claude Code branches each new worktree from the current `HEAD` and symlinks `node_modules` into each one.